**Questions and answers on the Code w/ Claude 2026 prompting session for agentic systems**

*Which Code w/ Claude 2026 session deals with prompting agentic systems?*
One session on that subject is "The prompting playbook," listed on claude.com under the page title "The prompting playbook | Session | Code w/ Claude 2026."

*What does it cover?*
According to its listing, the session is about taking the core principles of prompting, meaning the writing of instructions and context for a language model, and putting them to use with agentic systems.

*What kind of system does the listing call agentic?*
It names three things that such systems do. In the order given, they plan, act, and adapt.

*How is the session's description worded?*
The description is a single line: "How to apply core prompting principles to agentic systems that plan, act, and adapt."

*At which event does "The prompting playbook" appear?*
It belongs to Code w/ Claude 2026, where it is labeled a session.

*Where is its page?*
The listing for "The prompting playbook" is at https://claude.com/code-with-claude/session/tyo-the-prompting-playbook.